Two users of a chess-coaching app play through similar games with the same agent, yet one session costs less per turn. The cheaper user replies within a minute, while the other thinks for ten minutes between moves.

Timing matters because of prompt caching. In Claude Managed Agents, which is in beta on the Claude API and Claude Platform on AWS, cache entries use a 5-minute TTL (time to live) by default. Back-to-back turns inside that window benefit from cache reads, which reduce per-token cost. A ten-minute pause falls outside the default window.

To check, fetch each session once it is idle and compare `cache_read_input_tokens` with the uncached `input_tokens` in its `usage` field. The price of a cache read differs by model, so the size of the saving depends on which model the agent uses.